Elapsed-time stamps for Claude API agents live in the conversation and never in the system prompt, which stays as it was. Each stamp gives whole seconds in brackets, for example `[elapsed 252s]`. In Anthropic's technique, a fresh one is attached to the end of the newest `user` message ahead of every request, starting with the very first. Stamps from earlier requests aren't removed or rewritten, so the prefix that was cached still matches when the next request arrives.